**"This workspace's Claude app installation is out of date"**

This Claude Tag reply to `@Claude connect` in Slack begins: "This workspace's Claude app installation is out of date — it hasn't granted the [permission name] permission(s)". It means that the Claude Slack app was never granted a permission Claude now needs. Claude cannot issue a link code, also called a pairing code, until a Slack admin either reinstalls the app or approves its updated permissions.